**A registered marketplace whose plugins no longer load**

Having an entry in `~/.claude/plugins/known_marketplaces.json` doesn't guarantee that Claude Code loads a plugin marketplace. Every read of that file triggers a check, and a catalog whose entry fails it drops out together with its installed plugins. Two places explain what happened: `claude plugin list` in the shell, which gives a reason and fix per affected plugin, and the `/plugin` **Errors** tab in a session, which puts the fix beneath the reason. Both describe the marketplace with the words `is added but ignored`.